`new BetaManagedAgentsAlwaysAllowPolicy()` is the complete construction of that beta class in v13 of the Claude API C# SDK (API version `2026-10-21`). Required properties with one possible value became constants in v13, and this class has no required property left. A class that still has exactly one required property gains a constructor that takes it:

```csharp
new BetaManagedAgentsAlwaysAllowPolicy();          // none left
new BetaManagedAgentsTextBlock("Hello Claude!");   // one left
```